**I teach fifth grade and just started using Claude for planning. Is there a way to get what I make there into MagicSchool?**

Yes, if your organization has turned it on. The MagicSchool Connector, listed on the Claude marketplace under the name MagicSchool AI, lets educators save teaching content from Claude directly into their MagicSchool Resource Library. Whether you can use it is not your decision alone: your organization controls whether the connector is available, and it has to enable the connector before you can import anything. So the first thing to find out is whether your organization has enabled it. Once it has, content you choose to send goes from Claude into your Resource Library.